**Where do encryption key calls show up in audit logs?**

*I searched Data Access logs for calls that list our encryption key registrations on Claude Models on Google Cloud (Anthropic managed) and found nothing. Reads go there, don't they?*

Most routes of the `claude.googleapis.com` service do use the Data Access audit log type, but the encryption key routes are an exception. Google Cloud writes all of them to Admin Activity audit logs, and this holds for the two reads as much as for the writes:

```
POST   /v1/organizations/external_keys
GET    /v1/organizations/external_keys
GET    /v1/organizations/external_keys/{external_key_id}
POST   /v1/organizations/external_keys/{external_key_id}
DELETE /v1/organizations/external_keys/{external_key_id}
```

Look in Admin Activity for the list and get calls you were trying to find.